**Regular tool calling can already do several things in one turn. What's the downside?**

*My agent batches its lookups fine without running any code. Am I missing a cost somewhere?*

The cost is context. As the Claude Cookbook's tutorial of November 24, 2025 explains, traditional tool calling can sometimes batch operations together in a single turn, but all the raw data those tools return is sent through the model's context. Programmatic Tool Calling (PTC) on the Claude API avoids this: Claude writes code that calls the tools and processes their results in the code execution environment. In the tutorial's expense example, run with `claude-sonnet-4-6`, that code parsed JSON, filtered by status, summed amounts by category and compared them against budget limits without passing the raw expense data and metadata to the model.